**Q: Submitted a query via the Redshift Data API. How do I tell whether it finished, and where's the error if it broke?**

Call the `DescribeStatement` action with the statement's ID:

```json
{"Id": "..."}
```

The redshift-api skill in Anthropic's claude-tag-plugins repository describes the `Status` field in the response as moving from `SUBMITTED` to `PICKED` to `STARTED`, and then ending in one of three values: `FINISHED`, `FAILED` or `ABORTED`. For the reason behind a failure, read the `Error` field of the same response. It is empty when the statement succeeds, and it carries the SQL error message when the status is `FAILED`.